**Four mistaken assumptions about Claude Managed Agents, corrected**

**"An MCP server and its credentials are configured in one place."**
The MCP (Model Context Protocol) connector divides the setup. The agent is where the server gets declared. The credentials are vault-based, and they are injected at the session.

**"A vault is a minor add-on that is filled once."**
Vaults rank with agents, sessions and environments as one of the four pieces of the Managed Agents architecture. They hold credentials, and creating the vault is only the start: credentials can be added and rotated, OAuth refresh is covered, and archiving is available.

**"Setting `allowed_domains` settles what the agent can reach on the web."**
`allowed_domains` and its counterpart `blocked_domains` restrict the web search and web fetch tools, but two more controls apply inside a session: `allowed_hosts` and the organization's Console web settings. The domain lists are also subject to rules and can produce validation errors.

**"With a self-hosted sandbox, security is still handled for me."**
A sandbox becomes self-hosted through this setting:

```
config: {type: self_hosted}
```

The setup around it uses `ANTHROPIC_ENVIRONMENT_KEY`, `EnvironmentWorker.run` / `handle_item`, `environments.work.poller(drain)` and `beta_agent_toolset`. For such a sandbox the customer owns hardening, egress, key custody and trust boundaries, and there are things that Anthropic cannot do on the customer's behalf.